**`@mcp.tool` versus `@tool`**

`@mcp.tool` and `@tool` are two different Python decorators for defining tools, and they are easy to confuse. `@mcp.tool` comes from the MCP Python SDK and generates the tool's JSON schema from the function signature, using type hints and pydantic `Field` descriptions. `@tool` comes from the Claude Agent SDK and expects an explicit `input_schema` argument. When reading tool code, check which SDK it imports.